**The working folder in Claude Cowork**

A working folder is a single folder on your machine that Claude Cowork both reads from and writes to. For a competitive comparison, drag in the files the task uses: the competitor's pricing page PDF, their datasheet, your positioning doc and last quarter's comparison deck. Then give Claude access to that folder in the Claude desktop app. Claude takes its sources from there and saves the PowerPoint deck and the Excel matrix back into the same place.